Structured training is one of the starting steps that Claude Academy recommends to admins rolling Claude out to an organization. It consists of three formats arranged in a sequence: kickoff sessions, role-specific workshops, and office hours. The sequence is planned for each cohort, meaning each group of people that is onboarded. The "Set up and govern Claude" page lists this step as "Run structured training."